**Checking whether a delist request is still pending**

After asking Anthropic's directory to stop listing a live plugin with **Delist plugin**, a developer can check whether the request is still waiting. Open the plugin from **Submissions** in the developer portal at claude.ai/directory/manage, then open the menu in the page header. For as long as the request is pending, that menu shows **Delist requested**.